# Questions and Answers on Language and Styling in `quickdesign video subtitle`

These answers follow the quickdesign skill in anthropics/claude-plugins-community, which instructs Claude on burning captions into videos with the QuickDesign CLI.

**What happens with a video that is not in English?**
English (`en`) is assumed unless `--language` says otherwise, so the flag is required for other languages. Both 2-letter and 3-letter ISO codes are accepted. A Turkish video in the `minimal` style looks like this:

```bash
quickdesign video subtitle ./final.mp4 \
  --style minimal \
  --language tr \
  -o ./final-tr-subbed.mp4 --wait
```

**Must the video's length be supplied?**
Only for remote URLs, which need `--duration-seconds <n>`. Local files are measured automatically by `ffprobe`.

**How is a style preset chosen from a loose description?**
By keywords. "Viral", "punchy", "hook style" and "attention grab" point to `reels-pop`, while "editorial", "clean", "minimal" and "professional" point to `minimal`. A "lyric video", "music video" or "karaoke" request gets `karaoke`, and "creator selfie", "single word pop" or "TikTok-style" gets `tiktok`. With no style wish expressed, `--style` is omitted.

**Can the outline or animation be removed?**
Yes. A `--stroke-width` of 0 means no outline, and `--no-animation` disables the bounce-in. The outline's color is set by `--stroke-color`.

**How are captions moved?**
`--position` accepts top, center or bottom. `--y-offset` shifts them vertically in pixels, downward for positive values.

**What else can be overridden?**
The typeface (`--font`, any Google Font name), `--font-size`, `--font-weight` (normal, bold, black), `--color`, `--highlight-color`, `--background-color`, `--background-opacity` (0.0–1.0) and `--words-per-line`.